Clicks, impressions, click-through rate (CTR) and position, split by search query and by page, come from Google Search Console. Sessions, users, engagement, key events and revenue, split by channel and by landing page, come from Google Analytics 4. A Claude plugin whose marketplace listing says it reports on both sets of figures is Windsor.ai for Web Analytics.